An empty Amazon S3 bucket is all that a developer at a ski-resort booking company has made so far. His Claude-based trip assistant is supposed to have its workspace data written there, and he suspects a bucket alone isn't enough for Anthropic to reach it.

He is right. Customer-owned storage on Amazon S3, part of Enterprise Frontier Safeguards (EFS, in beta), needs three things, and you create all of them in your own cloud account:

1. The Amazon S3 bucket, which holds the data.
2. An encryption key, which encrypts the bucket.
3. Roles, which give Anthropic access to the bucket.

He still has the key and the roles to create. On Claude Platform, he then connects the bucket, key, and roles in the Claude Console. His account's logs will record each time Anthropic assumes one of those roles.